Sensitivity label blocking, the Claude setting that stops Claude from working with Microsoft 365 content carrying chosen Microsoft Purview labels, is a beta feature for Enterprise plans. Several kinds of organization can't use it: those that have enabled HIPAA, those with FERPA terms, and those with zero data retention terms. It is also unavailable for hybrid deployments and in government and national clouds.